Greeting-card verses are what a print shop's Go tool asks Claude Opus 5.6 to write. The call succeeds, but when the developer tries to hand the reply to the layout code as text, she finds that it is a list.

The Claude API Go SDK returns a reply as blocks in `response.Content`, not as one string. To reach the words, code loops over the blocks and uses a type switch on `block.AsAny()` to learn what kind each one is. Blocks of type `anthropic.TextBlock` carry their text in the `Text` field:

```go
for _, block := range response.Content {
    switch variant := block.AsAny().(type) {
    case anthropic.TextBlock:
        fmt.Println(variant.Text)
    }
}
```

Here `response` is the first value returned by `client.Messages.New`. For the card layout, she passes `variant.Text` to her own function in place of `fmt.Println`.